A population geneticist at a university already does much of her writing and analysis in Claude. For a new project she wants to ask questions of human genetic data that is tied to patients' health histories over time, and she would prefer to ask them in the same place where she works.

The Claude marketplace lists a plugin for this purpose, Helix GenoSphere, under the summary "Query human genomics & longitudinal clinical data". It brings the Helix GenoSphere™ dataset directly into Claude. That dataset is clinico-genomic: it joins exome sequencing of research participants with their linked longitudinal electronic health record (EHR) data.

To get started, she opens the listing at https://claude.com/marketplace/plugins/helix-genosphere and selects "Add to Claude", which opens in a new tab. Her access through the plugin is read-only, and she needs no SQL to put her queries.